**Q: I just finished my first MCP server. Is there a proper tool for poking at it, or do people just wire it into Claude and hope?**

There is a dedicated tool called the MCP Inspector. The maintainers of MCP make it specifically for testing, and you run it on your own computer, either in a web browser or on the command line. Its job is to let you exercise the tools your MCP server exposes. If your server offers `find_available_rooms` and `book_room` so that staff can reserve meeting rooms by asking Claude, the Inspector lets you call both tools yourself and read what comes back, so you find a broken tool before a staff member does.